# Runway Creative and Runway Agent

Runway Creative is an AI platform for generating and editing three kinds of media: video, images and audio. Its listing on the Claude Marketplace puts its audience at more than 65 million creators. The platform works from material that the user already owns, namely their footage, product shots and brand assets.

At the center of the platform is Runway Agent, which is powered by Claude. Its starting point is a brief, meaning the user's description of what is wanted. From there the work has three stages. Runway Agent turns the brief into a plan, then builds the assets, and then assembles those assets into the finished piece.

A piece of this kind can involve image, video and audio jobs, and Runway's listing says that the user does not have to select a model for any of them. By its account, Runway Agent picks the best image, video and audio model for each job. The candidates are not limited to Runway's own models, since the agent also draws on models from other leading labs. Two roles are therefore worth keeping apart: Claude powers the agent, while the media models that the agent chooses come from Runway and from other labs.

A project can also begin in Claude and move to Runway later. Animations can be exported from Claude Motion to Runway, where generated footage, voiceover and music can be added. The listing describes this route under the heading "Finish what you start in Claude."